Amara manages Claude Code policy for a distributed team and likes delivering everything centrally through server-managed settings. She now wants everyone to have the company's remote tool connections and tries to find where to paste in her fixed server file. There is no place for it.

`managed-mcp.json`, the file that gives administrators exclusive control over MCP servers, is a standalone file, so it cannot be delivered through server-managed settings. It has to be written to a system path on each machine by a process with administrator privileges.

If Amara mainly wants to hand out servers through managed settings, the `managedMcpServers` setting does that. Every user gets the remote servers she lists. The trade-off is that it comes without exclusive control: users keep the servers they add themselves. If those must stop loading, she needs to deploy the file.